**`tar`, `keep-names.sh` and `cp`: what to rerun**

`tar`, `keep-names.sh` and `cp` are among the commands that prepare a new self-hosted Claude Managed Agents release on Docker Compose. The preparation commands overwrite the new `.env` and `compose.config.yaml` every time, so save your edits to those files, then retry in the same terminal. After a `tar` error, fix the cause and rerun all the commands. After a `keep-names.sh` or `cp` error, do what the error says and rerun only those two from the old Compose directory. Add database or volume names to the old `.env` only if the error asks. Re-extracting the archive would erase any fix to the new `docker-compose.yml`.